**Decision guide: does your genomic analysis in Claude need a research database?**

Once a researcher shares genomic data and explains the goal, Claude can analyze differential expression patterns, build visualizations, and search scientific databases to contextualize what it finds. The setup depends on which of these jobs you need.

**If you want computation and figures only,** uploaded files are enough. The one required input is quantitative genomics data in CSV or TSV format, such as differential expression results or normalized counts. A database connection is an optional addition.

**If you want findings compared with published research,** give Claude access to a research database through a connector. There are two routes:

- Browse the tools from trusted partners, which are built for Model Context Protocol (MCP).
- Add a custom connector.

**If the connector you want is limited by platform,** plan to work in Claude for Desktop. Some connectors are only available there.

**If the goal is a literature review with citations,** connect Claude to PubMed. With that connection, Claude can access actual papers, pull specific experimental details out of them, and surface citations you might have missed. It supplies reference links to every article it mentions and points to specific sections that you can read more closely yourself.

A researcher who only needs a heatmap of adult and pediatric liver genes can upload the CSV files and begin. One who also wants to know what has been published about extracellular matrix proteins in pediatric liver should have PubMed connected before asking that question.